**Q: Refactoring a manual Claude API loop that sends requests from two places. Does each need pause handling, and can I skip it entirely?**

If you use a dedicated resume block for `pause_turn` (the stop reason returned when the server-side tool loop reaches its iteration limit), put it right after every request, so both call sites get it. It runs before any other `stop_reason` check, such as the test for `tool_use`.

You can omit the block when your main loop already handles `pause_turn` by appending the paused response to `messages` and sending the request again. One requirement remains in that case: cap the number of resumes. A loop that resends with no limit can run forever, so count the resumes and stop after a fixed number, such as 5.